Figma is the design application whose MCP server, the connector linking it to the plugin, comes included with the design plugin in Anthropic's knowledge-work-plugins repository. Designers who use something else will find Sketch, Adobe XD and Framer listed as alternatives, though these three are options and not included servers. Whichever product a user connects, the plugin's files refer to it through a single category placeholder, `~~design tool`.